`GET https://api.zoom.us/v2/report/users/{userId}/meetings` returns user-level meeting activity from Zoom's reporting API. In the usage-reporting guide of the partner-built Zoom plugin for Claude, the example function `getUserActivity` calls it with `from` and `to` dates and `page_size: 300`, then returns the `meetings` array from the response body.

```javascript
async function getUserActivity(userId, fromDate, toDate) {
  const response = await axios.get(
    `https://api.zoom.us/v2/report/users/${userId}/meetings`,
    {
      params: { from: fromDate, to: toDate, page_size: 300 },
      headers: { 'Authorization': `Bearer ${accessToken}` }
    }
  );
  
  return response.data.meetings;
}
```